When a university wants to bring Claude to its campus, the Anthropic offering intended for that setting is called Claude for Education. The people who get it started at the institution are its Owners and Admins. A staff member who has been asked to launch it can look in the Claude Help Center for the article titled "Get started with Claude for Education at your university (for Owners/Admins)", which is aimed at those roles.